**Troubleshooting entry: every turn fails behind a model gateway**

*Applies to:* self-hosted Claude Managed Agents, where your server sends its model calls through a model gateway.

*Symptom:* No turn succeeds, whether the expected reply is short or long.

*First check:* Confirm the model gateway's address and the credential that your server uses for it. Do this before you change any other setting.

*Second check:* Open the gateway's own log. An entry showing that the gateway refuses part of the request points at the gateway itself, and the fix is to bring it in line with the model gateway requirements.

*Third check:* Find out whether the gateway accepts streamed calls. A gateway that refuses them breaks every turn for as long as streaming is on. Make the gateway accept streamed calls if you can. Turning off streaming is the fallback for a gateway that you can't change in this way.

*Is streaming on?* Replies stream in every configuration but one: the `gateway` provider with its `streaming` setting, `inference.gateway.streaming`, off. A server on any other provider therefore streams, and it has to move to the `gateway` provider before streaming can be turned off.

*A similar symptom:* If short replies succeed and only long ones fail, the likely causes are different. Look at buffering in the gateway when replies stream, and at read timeouts when they don't.